**Got two words back, `Not found`, and nothing else. What order should I debug in?**

For a Compliance API call that authenticates with a key, check three things in sequence:

1. The key is sent in the `x-api-key` header.
2. The key starts with `sk-ant-api01-` (Compliance Access Key) or `sk-ant-admin01-` (Console Admin API key).
3. If both hold and only one path fails while others succeed, compare that path with the Compliance API reference.

The third check matters because a nonexistent path returns the same 404 status, `not_found_error` type and message as an unauthenticated request. The Security posture endpoint and the transparency log endpoints have their own causes for a bare `Not found`, and flagged message reads take an access token instead of a key.